**What retention rules cover the data my Agent Skills handle?** *I'm drawing a data-flow diagram of the Claude API features we call, and that box is still empty.*

Label it "standard retention policy." Agent Skills are folders of instructions, scripts, and resources that extend what Claude can do, and when you use them through the API, Skill data is kept according to the standard policy. The feature is not eligible for zero data retention (ZDR), so the diagram should not show Skills as ZDR-covered. The feature's stable status on the Claude API is a separate property and does not change its retention terms.